sec-default is the security-default mod that ships inside Claude Code; its source is in `mods/sec-default` of the anthropics/claude-code repository. One event it hooks is `tool.list`, whose answer is the session's tool pool for the model and for every agent. At that event it lists three kinds of tools exactly as the organization's tiers (the `prepend` and `append` plugin tiers) listed them: tools of the organization's managed MCP servers, tools of plugins the organization seats itself, and tools of MCP servers those plugins' own manifests declare. A plugin a person installs cannot remove or reword any of them.